**Decision guide: choosing between the Zoom Apps SDK and the Meeting SDK**

This guide follows the `zoom-apps-sdk` skill of the partner-built Zoom plugin for Claude, found in Anthropic's knowledge-work-plugins GitHub repository. The skill reduces the choice to two statements a developer might make:

- "I want a sidebar app inside Zoom" points to the Zoom Apps SDK.
- "I want to embed Zoom meeting UI inside my product" points to the Meeting SDK.

**If the experience belongs inside Zoom,** pick Zoom Apps, also called the Apps SDK. According to the skill, it is meant for a web app running inside the Zoom client. That covers an app in the in-meeting panel, in the main client or in webinar contexts, and it also covers the Layers API (immersive / camera mode) and collaborate mode (shared state).

**If the meeting belongs inside your product,** pick the Meeting SDK. The skill describes it as the way to place the Zoom meeting experience in your own app, outside the Zoom client. Two responsibilities come with that choice. Your website or desktop app hosts the meeting UI, and signature generation is something you handle on the server side.

**If the request names both,** the SDK choice waits. The skill gives one such wording, "show contents in Zoom App via Meeting SDK", and tells Claude to clarify first which experience the user actually wants: one inside Zoom, or one embedded in their own product. Once that is answered, the request matches one of the two statements above.